**Why not put the new rule in a user turn?**

Placing "do not discuss unreleased features" in a `user` message would work in the simple case, because a model such as Claude Sonnet 5.6 follows instructions that arrive there. The weakness is priority: the rule would be read as the end user's own words. Operator instructions win when they clash with user ones, and the `system` role marks them. Rewriting the top-level `system` field mid-session costs a cache miss, so the Claude Messages API offers a mid-conversation system message for this on supported models.